Running Claude Code on a cloud VM adds no separate fee for that virtual machine. What the work does consume is the plan's usage limits, the same ones that cover the rest of a person's Claude and Claude Code activity. This is how Claude Code cloud sessions are accounted for: a task run in the cloud counts toward the plan's limits alongside the user's other usage, and the VM isn't billed on its own.